An engineering manager, Nadia, edits her repository's sign-off rules in a pull request to add a new team. The **Claude Approvals** check comes back titled **This change breaks a policy file**, and she can't tell whether she caused the problem or inherited it.

Claude Approvals is the GitHub check that reports who still has to approve, and its title identifies which copy of a refused policy file is at fault. **This change breaks a policy file** points to the pull request's own copy. The messages appear in the check's summary under **Policy files in this change**, and Nadia fixes the file in this same pull request.

A different location applies when the check's summary names the organization's policy file. That file has to be fixed in the config repository.